The Implementation Guide for HIPAA Entities is the reference for how Eligible Services, the configurations covered under Anthropic's Business Associate Agreement (BAA), must be configured. It matters when a customer's teams work across multiple Anthropic organizations with different coverage. In that situation the customer is responsible for ensuring that protected health information (PHI) is submitted only through Eligible Services configured according to the guide.